Two weeks is the minimum age of the library versions that Claude pins when it makes artifacts, and each library is pinned to an exact version. Anthropic recorded this in the changelog of its agentic coding tool, Claude Code, as an improvement to artifacts. The release that introduced the behavior is Claude Code 2.1.293.